A Python or TypeScript developer who adds web search or another server tool to a JSON outputs request (`output_config.format`) needs the response's last `text` block, because earlier blocks can hold what Claude wrote around the tool call. The SDK parse helpers in those two languages look at the first `text` block, so they can pick up the wrong content. The method to use for these Claude API requests is `client.messages.create()`.